The owner of a small catering company has both HubSpot and Zoho CRM connected, because she is halfway through switching. When she asks how much business is in her pipeline, she wants to know which system the number will come from.

In Anthropic's Small Business plugin, the file `crm-of-record.md` treats HubSpot, Monday.com, Salesforce and Zoho CRM as peers. None is preferred: whichever one is connected is the CRM of record, the one system the plugin's skills read.

When two are connected, as in her case, the owner decides. She names one through the multiple-choice question in Step 5 of the plugin's router, the part that takes plain-English requests. The skill then says which CRM it is using and reads only that one for the lead pool and the pipeline totals, since merging two would double-count pipeline and duplicate contacts.